**Q: What pixel format do Zoom screen share frames come in, and how do I lay one out for OpenCV?**

Zoom Meeting SDK screen share raw data arrives in YUV420 (I420) format as a `YUVRawDataI420` object with separate Y, U and V buffers. The Windows example in the partner-built Zoom plugin for Claude (anthropics/knowledge-work-plugins) creates a `cv::Mat` of `height + height/2` rows by `width` columns, of type `CV_8UC1`. It copies in the Y plane from `GetYBuffer()` (width × height bytes), then the U plane from `GetUBuffer()` and the V plane from `GetVBuffer()`, each (width/2) × (height/2) bytes.

```cpp
cv::Mat yuvFrame(height + height/2, width, CV_8UC1);
memcpy(yuvFrame.data, data->GetYBuffer(), width * height);
memcpy(yuvFrame.data + width * height,
       data->GetUBuffer(), (width/2) * (height/2));
memcpy(yuvFrame.data + width * height + (width/2) * (height/2),
       data->GetVBuffer(), (width/2) * (height/2));
```